Priya is a contractor who builds apps on Workday for her clients, and she already does most of her other coding work by talking to Claude in a terminal. She wonders whether she can keep that habit when the job is a Workday app rather than switching to a separate way of working.

The Claude plugin marketplace lists a plugin for this, called Workday Developer Agent for Claude. It lets developers use Workday Developer Agent, Workday's agent for developing Workday Extend apps, from the Claude Code CLI, the command-line form of Claude Code. With the plugin installed, Priya can build Workday Extend apps by making her requests in Claude Code. The plugin connects those requests to Workday Developer Agent, so the starting point for her work stays the command line she already uses.